To track what has changed since the last board preparation, which commitments were made and what is still outstanding, Airtree compares fresh research with the earlier prep. That research draws on four places: the board materials in the portfolio company's Google Drive folder, company mentions and updates in Slack, the web for competitor news and market developments, and public market comparables within the competitor set. The venture firm does all of this with a board meeting preparation Skill it built for Claude Cowork.